**`issuer_url` and shared platforms**

`issuer_url`, the body parameter of the Claude API's Update Federation Issuer endpoint that replaces the `iss` claim value to match, has a restriction. Changing it to a well-known shared platform is rejected while any live rule under that issuer would not constrain tenant identity. A federation issuer is an external OIDC identity provider that the organization trusts, and a single live rule lacking a tenant constraint is enough to cause the rejection.